**Back-office tasks handled as conversations with Claude**

Drafting journal entries, automating data registration and getting instant analysis of business data are three jobs that one Claude marketplace listing says can be done by describing what you need. That listing frames the idea as "Turn everyday back-office tasks into effortless conversations." The data involved lives in freee products such as Accounting, HR and Invoicing, and the plugin making the claim is the freee plugin for Claude.